During a browser task, Claude Code may stop to ask permission before Claude acts on a site through the Claude in Chrome extension. One of the offered options allows every action on that site, and it lasts for the session. You can recognize this permission request by its first words, which are `Claude in Chrome wants to`.